Dynamic client registration under the Tunnel OAuth configuration (the Claude Enterprise connector setting for OAuth through an MCP tunnel) takes its scopes from the MCP server. Claude registers the scopes named in the server's `401` response. When that response names none, Claude uses the `scopes_supported` list in the server's protected-resource document, `/.well-known/oauth-protected-resource`. Every entry in **Requested scopes** has to be in the registered set. If one isn't, use your own OAuth client.